A parcel-locker company's cluster enforces network policy with Amazon VPC CNI. Its engineer is filling in `cma-values.yaml` to route agent sandboxes through the egress gateway of self-hosted Claude Managed Agents, and has reached `egress.gateway.apiServerCIDRs`, the list for the cluster's API endpoint.

This command prints the endpoint's addresses and port:

```bash
kubectl get endpoints kubernetes -n default
```

The addresses go into `apiServerCIDRs`, in the form `203.0.113.10/32`. Ordinarily, a port other than 443 also calls for `egress.gateway.apiServerPort`.

His cluster is the exception. Where Amazon VPC CNI enforces network policy, `apiServerPort` remains `443`, and the list needs one more entry. He runs:

```bash
kubectl get service kubernetes -n default
```

He copies the `CLUSTER-IP` value from that output into `apiServerCIDRs` as a `/32`, next to the endpoint's addresses.